**Q: Our alert on error-status spans got noisier after a Claude Code update in December. Did something change in the telemetry?**

It did. In Claude Code 2.1.346, released on December 11, 2026, failed turns were given the status error in OpenTelemetry. Any dashboard or alert that counts spans with that status can show different numbers after the update, and the release came with a warning to check them. Review the queries behind your alert with failed turns in mind. That version also added more detail to OpenTelemetry spans: `error.type`, request settings and tool names. Running `claude --version` on a machine tells you whether it has reached 2.1.346.